A hallucination, in the example Lydia Hallie gives in her July 7, 2026 article "Choosing a Claude model and effort level in Claude Code," is Claude confidently calling an API that doesn't exist. The article explains it as the model's weights, the numbers fixed during training, producing a token sequence that looks plausible from training patterns. It is not a failed lookup.